How does a command-line tool that explains chess positions print Claude's analysis the moment each fragment arrives? Its author has a streaming loop running in C#, but the loop receives several kinds of event and not all of them carry words.

With the Claude API C# SDK, every item is a `RawMessageStreamEvent`, and two checks isolate the text. `TryPickContentBlockDelta` succeeds when the event is an incremental update to a content block. `TryPickText` on `delta.Delta` then succeeds when that update is text, and `text.Text` holds the fragment:

```csharp
await foreach (RawMessageStreamEvent streamEvent in client.Messages.CreateStreaming(parameters))
{
    if (streamEvent.TryPickContentBlockDelta(out var delta) &&
        delta.Delta.TryPickText(out var text))
    {
        Console.Write(text.Text);
    }
}
```

Events that fail either check are skipped. These fragments are for display. If the tool later needs the full `Message`, it should let a `MessageContentAggregator` collect the events rather than join deltas by hand.